Code that deduplicates Claude Managed Agents events needs each event's ID regardless of which variant the event is. In Java, that cross-variant `id` is taken from the event's underlying JSON: unwrap it, treat it as an object with `JsonValue` entries, and read the `"id"` key as a string. The accessor that supplies the raw value is `_json()`, and the same steps work for listed past events and for streamed ones.

```java
for (var past : client.beta().sessions().events().list(session.id()).autoPager()) {
    Optional<Map<String, JsonValue>> obj = past._json().orElseThrow().asObject();
    System.out.println(obj.orElseThrow().get("id").asStringOrThrow());
}
```

This Anthropic Java SDK snippet needs `import com.anthropic.core.JsonValue;`.